Whenever a translation agency changes the secret its export job uses, the job throws away its saved bookmark and downloads the whole Claude event history again. The developer added this on the assumption that a bookmark obtained with one credential is useless with another.

That reset can be removed. The bookmark is a Compliance API pagination cursor, a marker of position in a paged result, and cursors are scoped to the organization rather than to the key. One stored before a key rotation is still valid after it.

The developer keeps the stored cursor untouched and rotates in the usual order: create a new key with the same scopes, update the job to use it, verify that the job succeeds, then delete the old key. The export continues from its saved position using the new key.